**Pixel coordinates with a pre-resized image**

Pixel coordinates are the format to request from Claude after you have resized an image yourself to fit the model's limits. State it explicitly in the prompt, for example: "Return the click point for the Submit button as `[x, y]` in pixel coordinates." The values that come back apply directly to the image you sent. If your code needs normalized coordinates, divide by the sent image's width and height. The original image's dimensions and the padded dimensions are both wrong divisors.